# A pairing conversation about system messages and cache hits

Two engineers are looking at a support assistant built on the Claude Messages API with `claude-opus-5-6`. It changes instructions with mid-conversation system messages, which are `role: "system"` entries appended to `messages`.

**Dana:** I stopped editing the top-level `system` field, yet I see no cache reads.

**Ravi:** Does the request contain `cache_control` anywhere? The system message won't create a cache entry for you. You need the top-level automatic caching field or an explicit breakpoint on a content block, or there is nothing to preserve.

**Dana:** Where would an explicit one go?

**Ravi:** On the last block that is identical from request to request. That might be the end of `system`, the end of your tool definitions, or a stable spot in the history. The new instruction goes after it:

```json
[
  {
    "role": "user",
    "content": [
      {
        "type": "text",
        "text": "Here is the product manual...",
        "cache_control": { "type": "ephemeral" }
      }
    ]
  },
  { "role": "system", "content": "From now on, reply in Spanish." }
]
```

It lies beyond the cached prefix, so the prefix hash is the same and the cache hits.

**Dana:** Then the instruction stays uncached forever?

**Ravi:** No. This one isn't turn-scoped with `clear_at`, so it joins the stable history. Next turn, move the breakpoint past it, or let automatic caching do that, and it's read from cache like any other turn.

**Dana:** When the customer switches to French, I'll overwrite it.

**Ravi:** Append another system message instead. Editing or deleting a sent one invalidates the cache from there on. On models with preserved thinking it also invalidates every later thinking block, and you can get a 400 error.